Claude Managed Agents is a suite of composable APIs for building and deploying agents at scale. It supplies three things needed to get long-running agents into production: a harness, security controls and infrastructure. Anthropic says the harness is tuned to Claude, which means that tool calls, context handling and retries match how the model behaves.